A recording studio's engineer has admin rights on the control-room Mac and half an hour to get it ready for a mix-notes agent that recalls each band's preferences. The agent uses memory stores in self-hosted Claude Managed Agents (beta on the Claude API), so the worker process needs a writable `/mnt/memory`, which the read-only macOS root volume doesn't allow directly.

Four steps, in this order:

```bash
# 1. Create the directory, owned by the worker's user
sudo mkdir -p /System/Volumes/Data/mnt/memory && sudo chown "$USER" /System/Volumes/Data/mnt/memory
# 2. Inspect synthetic.conf, then add the mnt line once
cat -et /etc/synthetic.conf
printf 'mnt\tSystem/Volumes/Data/mnt\n' | sudo tee -a /etc/synthetic.conf
# 3. Create the link
sudo /System/Library/Filesystems/apfs.fs/Contents/Resources/apfs.util -t
# 4. Check
ls -ld /mnt /mnt/memory
```

In step 2, he skips the addition if the identical line exists and stops if a different `mnt` line does. He starts the worker once step 4 shows the link and the right owner. Anthropic has tested this setup on macOS 26.7.1 with the `ant` CLI worker.